**Resuming truncated output in code on legacy Claude Haiku 4.5**

To make Claude Haiku 4.5 finish a response that stopped at its `max_tokens` limit, send two messages: the same user prompt as before, then the partial text in an assistant message. In the Python SDK code below, `prompt` holds the original prompt and `message` is the first, truncated response.

```python
message2 = client.messages.create(
    model="claude-haiku-4-5",
    max_tokens=4096,
    messages=[
        {"role": "user", "content": prompt},
        {"role": "assistant", "content": message.content[0].text},
    ],
)
print(message2.content[0].text)
```

Swapping in Claude Opus 5.5, Claude Sonnet 5.5, Claude Fable 5.1 or Claude Haiku 5.5 produces a 400 error. This request shape is the prefill continuation shown in a Claude Cookbook notebook dated May 8, 2024.